**Before I write any code: what's the overall sequence of steps a Zoom Meeting SDK app on Windows goes through?**

There are four stages, as laid out by the Windows Meeting SDK skill in the partner-built Zoom plugin from Anthropic's knowledge-work-plugins repository. First comes InitSDK, which initializes the SDK. Second is AuthSDK, which authenticates with a JWT. Third is JoinMeeting, and the fourth is subscribing to raw data. Two of these stages produce a callback: authentication leads to an OnAuthComplete callback, and joining leads to an onInMeeting callback. The skill warns that callbacks won't fire unless the app runs a Windows message loop.